**`PermissionDenied` (Claude Code hook event)**

`PermissionDenied` is one of the lifecycle events at which Claude Code runs hooks, the user-defined handlers that execute automatically during a session. It runs when the auto mode classifier denies a tool call. Denials without a verdict count too: those where a safety check separate from auto mode refused the classifier's own request, and those where the classifier's response didn't parse. A handler on this event can log denials, adjust configuration, or tell the model that it may retry the tool call.